Firewall logs for a self-hosted Claude Managed Agents sandbox won't be where web research gets controlled, since that traffic originates server-side at Anthropic rather than in your container. Governing it means going to two other places: the organization-wide web settings found on the Capabilities page in the Console, and the agent toolset's `enabled`, `allowed_domains` and `blocked_domains` fields. The tools subject to this arrangement are `web_search` and `web_fetch`.